**From 100 to 2000 lines: file input changes in Claude Code**

A limit of 2000 lines replaced the earlier 100 on July 18, 2025, when Claude Code 1.0.53 changed the point at which @-mentioned files were truncated. Hidden files began appearing among suggestions for @-mentions, and in file search, on July 30, 2025, with version 1.0.64. Between those two dates, on July 23, release 1.0.58 gave Claude Code support for reading PDFs.